**The four values of `secret_store.type`**

`secret_store.type` tells a self-hosted Claude Managed Agents server which secret manager receives the secrets of new vault credentials. It takes one of four values:

* `aws_secrets_manager` for AWS Secrets Manager
* `gcp_secret_manager` for Google Cloud Secret Manager
* `azure_key_vault` for Azure Key Vault
* `hashicorp_vault` for HashiCorp Vault

Choose it once. After a change to `type`, the server no longer finds the secrets that it wrote earlier, until the old value is restored.